**Claude Code's automatic plugin dependency install: what a failure does**

When Claude Code copies a plugin into its cache, it automatically installs the Node.js packages (npm or Bun) that the plugin declares in its own `package.json`, provided the plugin ships a supported lockfile. This step can fail, for example by exceeding the 60-second timeout, or Claude Code can skip it, for example when the only lockfile is `yarn.lock`. Neither outcome blocks the plugin. It still loads, but any part of it that needs the missing packages, such as a hook or an MCP server, may not work.